**Deciding whether to identify end customers to Anthropic**

Start by asking who uses Claude through your company. When the answer is only your own company, there is nothing to implement. When you deliver Claude to outsiders as part of a product or service, you are the kind of platform that Anthropic built user profiles for: opaque identifiers assigned to each end customer. Implementing user profiles is mandatory in certain cases, one of them being an instruction from Anthropic to use them.